**Q: One of our services still calls a pre-4.5 Claude model, and I want its overflow handling to match our newer services. Possible without switching models?**

Yes, with a beta header. On models earlier than Claude 4.5, the Claude API returns a validation error when input tokens plus `max_tokens` exceed the context window size. Claude 4.5 models and newer accept such a request and stop with `stop_reason: "model_context_window_exceeded"` if generation reaches the limit. To opt the earlier model in to that behavior, send this beta header value:

```
model-context-window-exceeded-2025-08-26
```

One case stays the same with or without the header: when the input alone is larger than the context window, the API returns a 400 `invalid_request_error` ("prompt is too long") on every model.